A developer building a contract-review script needs a rough cap on how much document text goes to Claude. She has been eyeballing page counts and deleting the end of long files by hand.

The Claude Cookbook guide "Summarization with Claude" offers a small Python helper, `prepare_for_llm`, that truncates the text to a token budget. Tokens are the units in which a model's input is measured, and the helper estimates them from the character count:

```python
def prepare_for_llm(text, max_tokens=180000):
    return text[: max_tokens * 4]  # Assuming average of 4 characters per token
```

Two cautions apply. The limit is only approximate, because 4 characters per token is an assumed average and no tokens are actually counted. The slice also drops everything past the cutoff, so with the default of 180000 tokens, only the first 720,000 characters survive. Clauses located beyond that point never reach the prompt and cannot appear in the summary.